**Attributing a Claude API request to an end-user or customer**

When a platform makes a Messages, Message Batches or token counting call on behalf of one of its end-users, or of a company that it resells Claude access to, it can mark the call as belonging to that entity. The entity is recorded in a user profile, the beta `BetaUserProfile` object, whose `id` looks like `uprof_...`. Placing that `id` in the `anthropic-user-profile-id` header of the call makes the attribution.